A spreadsheet built by a legal-glossary app's developer sorts Claude models by their German figure on Global-MMLU and declares the top row the winner. It also flags Italian as "weaker" than Spanish on Claude Opus 5.6, at 99.3% versus 99.6%.

Both conclusions misread Anthropic's multilingual table. Each figure is a percentage of that same model's English score, with English fixed at 100%. Every model has its own baseline, so the table compares languages within a model and shouldn't be used to rank models. Claude Sonnet 5.6's 98.8% in German describes its German relative to its own English.

The Italian and Spanish gap is 0.3 points, and differences under about 1 percentage point are within measurement noise. A gap worth noticing looks like Claude Haiku 5.5's Spanish at 98.1% against its Yoruba at 87.0%. The developer removes the ranking and reads down each model's column instead.